**`sessions.create()`: early failure for mounts, no sandbox yet (Claude Managed Agents)**

`sessions.create()` starts a session in Claude Managed Agents and resolves its resources, such as a `github_repository` mount. If a mount is broken, the failure surfaces at this call, ahead of any token consumption. The call stops short of one thing that developers might expect from it: it does not itself provision the sandbox, the place where the agent's tools execute. Success therefore shows that resources resolved and does not show that a sandbox is up.